Claude Fable 5.1's keep-alive figure for 45-minute pauses, $0.71 USD per 5-issue session on August 26, 2026, reflects a client that retried. A keep-alive request resends the unchanged prefix with `max_tokens: 0` to hold the 5-minute prompt cache. Anthropic averaged six sessions in which any refused keep-alive request was sent again within two seconds. Three other sessions sent each keep-alive request a single time, lost some to rate-limit refusals, and were excluded from the mean.